**Interpreting buttons, menus and screen captures**

An agent that operates software through screen captures has to understand what each capture shows and recognize the interface elements in it, such as a button or a menu. Greater reliability at that kind of interpretation, measured against earlier Claude models, comes from improved vision capabilities. Those capabilities belong to Claude Opus 4.5 and Claude Opus 4.6, and computer use is one of the places where developers see the benefit.